A sentence in a prompt that asks Claude to think more or less may have no effect, since prompts depend on their precise wording. When that happens, a more direct sentence is the thing to try. A developer who wants a calibrated way to change how readily Claude reasons under adaptive thinking (where Claude picks its own thinking depth per request) should reach first for the effort setting and prefer it to wording changes.